**Why would anyone fill a retrieval eval for Claude with made-up companies? Real ones seem more realistic.**

Real, named entities carry a risk: the model may be able to answer from parametric memory, meaning what it absorbed in training, even though the case is meant to test retrieval or tool use. A pass on such a case doesn't show that the model looked anything up.

If your goal is to learn whether the model can do the work, pick subjects that recall alone can't carry. Synthetic entities achieve that, and real ones can too when they are obscure enough. For each case about a real subject, ask whether a well-read model could answer with no tools at all.